Should a spiffe-helper sidecar mount the SWA Agent's socket file or the folder that holds it? For Kubernetes pods that reach the Claude API through Idira Secure Workload Access (SWA) and Workload Identity Federation, mount the folder. That way the mount survives a restart of the agent. The folder is `/tmp/swa-agent/public`, it should appear at that identical path in the sidecar, and the volume type that provides it is `hostPath`.